Safety classifiers can decline a request sent to Claude Haiku 5.5, and server-side fallback is not available for that model. Handling the outcome is therefore the job of the calling application. To recognize the case, the application reads the stop reason on the response, which holds the following value.

```
stop_reason: "refusal"
```